**Q: Keep mixing up `fromEnvironment` and `withCredentials`. Which goes with which cloud client in PHP?**

Three platform clients in the Anthropic PHP SDK are created through these static methods:

| Client | Platform | Static method |
|---|---|---|
| `Anthropic\Vertex\Client` | Claude Models on Google Cloud (Google managed) | `::fromEnvironment()` |
| `Anthropic\Foundry\Client` | Microsoft Foundry | `::withCredentials()` |
| `Anthropic\Bedrock\Client` | Amazon Bedrock `bedrock-runtime` (`InvokeModel` API) | either one |

Of the three, only the Bedrock runtime client offers a choice. The remaining platform clients are instantiated with `new`: `Anthropic\Bedrock\MantleClient` takes `awsRegion:`, while the beta clients `Anthropic\Aws\Client` and `Anthropic\GoogleCloud\Client` take `workspaceId:`.